Reviewing a cost model for a weather-data charting agent, a teammate spots two time-based rows: one for the hours that the sandbox runs code, and one for the hours that the Claude Managed Agents session is active. The total looks like the same hour paid twice.

One row has to go. Code execution has a billing model based on container hours, but when you use Claude Managed Agents, session runtime replaces it. Container hours are not billed separately on top of session runtime.

The corrected model has tokens at the standard rates for the chosen Claude model, and session runtime at $0.08 USD per session-hour, counted only while the session's status is `running`. Ten hours of `running` time therefore cost $0.80 USD in runtime with no container charge added. These rates don't cover Amazon Bedrock, where AWS bills Managed Agents usage.